Before a board meeting, a treasurer wants an outside check on the wallet balances in his accounting system. He needs one version of the results to click through and another to attach to the meeting papers. His books are in TRES Finance, so the `tres-asset-balance-validation` skill in the TRES Finance plugin for Claude Code fits. It validates wallet balances in TRES Finance against DeBank and produces a discrepancy report in two forms: an interactive HTML file and a PDF.

The check has a limit he should know about first. Only EVM-compatible wallets are supported, which the skill attributes to a DeBank limitation. Exchange accounts, non-EVM chains and empty wallets are skipped, so the report will not validate any such accounts his organization tracks.